A support lead is dividing duties for a fleet-maintenance assistant built on Claude. A bus operator is about to start storing its safety data in its own cloud account, and the lead has penciled in her own staff for all the review work, assuming the operator will never look at any of it.

Under Enterprise Frontier Safeguards (EFS) on Claude Platform, that row of the plan belongs to the operator. When a customer holds its own bucket, the customer's team reviews that customer's Safety Cases. The team can read them, and they show part of the prompts and instructions that the vendor put into the operator's traffic. The encrypted copy of that text, called Sealed Safety Data, stays unreadable to the operator's team. If the vendor can't accept the operator seeing even part of its prompts, the vendor should hold the bucket itself.